`google-ads-audit` is a skill in the Google Ads by Markifact plugin, which Markifact offers in the Claude marketplace. It runs a full Google Ads audit through Markifact and is meant for use when the user asks to audit a Google Ads account. The skill scores 52 Google Ads audit checks, marking each as Pass, Evaluate or Fail, across areas that include account settings.